The MCP Apps repository, `modelcontextprotocol/ext-apps`, publishes example servers that run locally with `npx` and connect to Claude Desktop through its configuration file. Each comes with a ready-to-use config snippet. Four of them are Customer Segmentation (data visualization with scatter charts and clustering analysis), Map (an interactive 3D globe viewer using CesiumJS), ShaderToy (real-time GLSL shader compilation and display), and Sheet Music (ABC notation rendering with interactive audio playback). The repository holds more examples as well.